# Reviewing Draft Posts About Claude Code

An engineer who champions Claude Code on their team drafted two posts and asked for a review. The test applied to each draft is whether a colleague could reuse something from it tomorrow.

**Draft 1**

> I migrated the payments service with Claude.

*Review:* This reports a finished outcome, so it is a status update. Readers learn that the work is done but get nothing they can try. Techniques compound as they spread through a team, and status updates do not. Replace it with something learned along the way.

**Revision 1**

> Learned that @-mentioning a directory works in Claude Code. I pointed it at `@src/components/` and asked which components were missing tests, and it surfaced two I had overlooked.

An @-mention points Claude Code at a path, and this revision shows that the path can be a whole directory.

**Draft 2**

> Claude saved me a lot of time this sprint.

*Review:* The same problem applies. Name the feature and say how to reach it.

**Revision 2**

> Plan mode (Shift+Tab) shows exactly which files will be touched before any edit is made. That preview is why I am comfortable using Claude Code on shared code.

**Placement.** Both revisions belong where the team already reads, such as an engineering channel, a standup thread, or a pull-request description. Prompts, screenshots and small wins from the author's own work all make suitable material. Keep the real directory name in Revision 1: an example from the team's own codebase convinces more than external documentation does, since colleagues can see how Claude Code applies to problems they share with the author.